A Homebrew tap, opt-in telemetry and plugins are the three goals the QuickDesign CLI sets for its 1.0 release. None of them is listed as delivered: the project's README roadmap puts them under v1.0 of @quickdesign/cli and leaves that version without the completion mark given to earlier releases.